**`approve` and `deny` on connector requests (Anthropic Rust SDK, beta)**

`approve` and `deny` are the two methods on `client.beta().organization().connector_requests()` that act on a connector request. In the Anthropic Rust SDK, `approve(ConnectorRequestApproveParams)` sends `POST /v1/organizations/connector_requests/{directory_connector_id}/approve`, and `deny(ConnectorRequestDenyParams)` sends `POST /v1/organizations/connector_requests/{directory_connector_id}/deny`. Each beta method has its own params struct, and awaiting either one returns a `BetaConnectorRequest`.

```rust
// params: ConnectorRequestApproveParams; returns BetaConnectorRequest
client.beta().organization().connector_requests().approve(params).await
```